Four things must be true before you can say that an MCP tunnel client in Claude Enterprise uses your HTTP forward proxy. The first `relay.anthropic.com` hostname has the proxy's name on a `path` line and `OK` leading its `auth` line, and the second hostname has the same pair. Three out of four means stopping, fixing the problem and testing again. These lines come from the tunnel client's `doctor` command.